The listing for Send, a Claude marketplace plugin that publishes HTML made in Claude as a sharable link, positions it against other products. It calls Send "an Artifacts & Gamma alternative with zero Claude branding." For building prototypes and widgets, it describes Send as a Lovable/Bolt/v0 alternative. The listing also names sales pitch decks, websites and supporting code for web applications among the things users can make.